Sofia's support team pastes ticket numbers into Claude Code from a browser tab, and she would like suggestions to appear as they type. Her lead also wants a way to turn away certain agents that workflows start.

A mod, an extension that hooks into Claude Code events, can do both. Claude Code 2.1.292 (October 6, 2026) added `prompt.autocomplete`, an event that a mod hooks to add its own rows to the prompt box's autocomplete list. Sofia hooks that event and supplies ticket numbers as rows.

The same release added workflow agents to the `agent.spawn` mod hook, with their run and index, so a mod can refuse them. For her lead's request, she hooks `agent.spawn`, looks at the workflow agent's run and index, and refuses the ones the team does not want. Both need 2.1.292 or later.